**Q: Before I invest time writing skills for Claude: isn't this a proprietary format that locks me in? I also maintain my own agent platform.**

The format is open. The Agent Skills specification is published as an open standard at agentskills.io, so the skills you create (folders of instructions, scripts, and resources for specialized tasks) aren't locked to Claude. The same skill format works across AI platforms and tools, provided that they adopt the standard.

For your own platform, a reference Python SDK is available to developers who are implementing skills support. The specification and that SDK are the two resources to look at when adding Agent Skills support.